**`allowManagedHooksOnly` in Claude Code**

`allowManagedHooksOnly` is a setting that an organization can set for Claude Code. When it is set, hooks in your user, project, and local settings files don't run, and the `/hooks` menu doesn't list them. The menu signals this state with the message `Only hooks from managed settings run here`.